An agent ID in Claude Managed Agents is a lasting reference. Agents are persistent, so the ID that `$client->beta->agents->create` returns in the Anthropic PHP SDK stays usable: the application stores it and passes it to every later `sessions->create` call. Calling `agents->create` in the request path, meaning the code that runs for each incoming request, is the pattern to avoid. In this handler, `$storedAgentId` and `$storedEnvironmentId` were saved during setup.

```php
$session = $client->beta->sessions->create(
    agent: $storedAgentId,
    environmentID: $storedEnvironmentId,
    asyncTools: ['type' => 'enabled'],
    title: 'Customer request',
);
```